**I understand the material on paper but want to practice before my exam. Can Claude give me something hands-on without leaving the chat?**

Ask Claude for something interactive, and it builds a practice tool as an inline visual, right in its answer, with the explanation beside it. That tool could be a simulation whose inputs you change, a quiz that shows where you're off, or a problem that responds while you work it. For the exam, try "Quiz me on this concept — I want to find the gaps before the exam does." Inline visuals are in beta for all plans and need claude.ai on the web or a desktop app, since mobile isn't supported yet.